**Can I get my money back on an unused Claude usage bundle?**

*I figured I could buy the big bundle, and if I don't use it all, either request a refund or keep the rest indefinitely. Right?*

Neither assumption is safe. Purchases of Claude usage bundles, the discounted prepaid usage credits on Pro, Max, Ultra, and Team plans, are non-refundable. As for keeping the balance, when a bundle expires depends on two things: your plan and where you live. Pro, Max, and Ultra subscribers can find details in the Help Center material on usage credit expiration and refunds. Team customers should read "Manage usage credits for Team and seat-based Enterprise plans." Check the expiration terms that apply to you before choosing a size.